The on-call guide for a chess-commentary site has a heading that reads "How long before a stuck Claude call gives up?" The site never configured this. Post-game reports arrive as one complete response, while live commentary arrives piece by piece.

Those two styles fall under different defaults in the Anthropic Python SDK, so the guide needs two numbers:

| Kind of call | Default limit |
| --- | --- |
| Non-streaming request, such as a post-game report | Times out after 10 minutes |
| Stream that has started, such as live commentary | Fails after 5 minutes with no data |

The second figure measures silence on a stream already under way. Both limits are adjustable with the `timeout` option. One more line is worth adding to the guide: the SDK retries requests that time out twice by default.